Moving an agent's bash and file work onto your own infrastructure leaves its web traffic where it was. In Claude Managed Agents, searches and page fetches are executed on Anthropic's servers in both cloud and `self_hosted` environments, and self-hosting does not narrow the sites they can touch. A developer who wants boundaries in that setup writes a domain list per tool, choosing either the only permitted hosts or the forbidden ones. Those lists are `allowed_domains` and `blocked_domains`, placed on the `web_search` or `web_fetch` entry in the `configs` of `agent_toolset_20260401`.